**Asking the user of a Claude Code plugin for a value**

Some Claude Code plugins depend on a value that the user has to provide, such as a token for a deployment API. The author declares that value in the plugin manifest, `.claude-plugin/plugin.json`, and Claude Code prompts the user for it. The declaration below sets `type`, `title`, `description` and `sensitive`. Unknown keys inside such an option are errors that prevent loading. The manifest key that holds these declarations is `userConfig`:

```json
{
  "name": "deploy-tools",
  "userConfig": {
    "api_token": {
      "type": "string",
      "title": "API token",
      "description": "Token for the deployment API",
      "sensitive": true
    }
  }
}
```